**Streaming chunks for a Claude support chat: show them immediately or hold them? And do I keep anything afterward?**

Show them immediately, and keep the finished answer. Each chunk, meaning each piece of text that the stream delivers, should be displayed as it arrives, which simulates real-time typing for the customer. Holding chunks back until the end would return you to the wait that streaming is meant to hide.

Saving is a separate step. Implement a mechanism that stores the full response, so that a customer who navigates away from the chat and comes back can still view what Claude wrote. For example, someone who leaves to look up a policy number should find the complete reply available on return.